# Design note: what the MCP Inspector puts in a new catalog

The MCP Inspector's catalog is its own writable list of Model Context Protocol servers, intended as your working set and editable in the web UI. It is chosen with `--catalog <path>` and otherwise defaults to `~/.mcp-inspector/mcp.json` or the `MCP_CATALOG_PATH` environment variable. When the file is absent, the Inspector creates it and writes initial contents, a step called seeding. Those contents depend on which client does the seeding.

The web backend writes three sample servers, so that a first launch has something to connect to immediately:

```json
{
  "mcpServers": {
    "filesystem-server-default": {
      "type": "stdio",
      "command": "npx",
      "args": ["-y", "@modelcontextprotocol/server-filesystem", "/tmp"]
    },
    "everything-server-default": {
      "type": "stdio",
      "command": "npx",
      "args": ["-y", "@modelcontextprotocol/server-everything"]
    },
    "example-server-default": {
      "type": "streamable-http",
      "url": "https://example-server.modelcontextprotocol.io/mcp"
    }
  }
}
```

The CLI and TUI (terminal UI) clients write `{ "mcpServers": {} }` and nothing more. They are non-interactive or list-driven, and sample entries there would be noise.

Two limits hold in every client. First, seeding happens only when the catalog file does not exist yet. A file that the CLI already created empty therefore does not gain the samples when the web client opens it later.

Second, seeding belongs to catalogs alone. A file passed with `--config <path>` opens a read-only session: it is served as-is, is never written, seeded, or migrated, and cannot be edited in the web UI. `--config` has no default and must be passed explicitly. Where a missing catalog gets created, a missing `--config` file stops the run with an error.